# Tokens in MCP Authorization: Who They Are For and Where They Are Kept

Version 2026-07-28 of the Model Context Protocol (MCP) authorization specification sets security requirements for anyone building an MCP client or server. These come on top of a general obligation: implementers MUST follow the best practices in OAuth 2.1 Section 7, "Security Considerations." Several of the MCP rules concern the tokens that an authorization server issues and that a client presents to reach protected resources.

## Audience

A token's audience is the party it was meant for. Resource Indicators, defined in RFC 8707, bind a token to that intended audience, although the binding takes effect only when the authorization server supports the capability. MCP asks clients to make current and future adoption possible: a client MUST put the `resource` parameter in its authorization requests and also in its token requests.

The receiving side has a matching duty. Every MCP server MUST validate that a token presented to it was issued specifically for its own use, a check called token audience validation. Token passthrough is explicitly forbidden.

## Storage

Audience checks establish which server a token belongs to, while theft is a separate threat. An attacker who obtains a token can reach protected resources with requests that look legitimate to the resource server. Tokens can be taken from either end of the connection: from what the client has stored, or from what the server has cached or written to logs.

For that reason, the storage requirement applies to both parties. MCP clients and MCP servers alike MUST implement secure token storage and follow the OAuth best practices in OAuth 2.1 Section 7.1.